# Deciding whether a Claude tool should run async

Async tools are a stable feature of the Claude Messages API, available on select models such as Claude Sonnet 5.5. They let an application report a tool call as still running and send the outcome later. These questions settle whether a given tool is a good candidate.

**How long does the tool take?** The feature is meant for custom tools that run for minutes: a test run, a build, or a job on another system. A tool that finishes in seconds is simpler with an ordinary result, since delivering a result later usually costs one more request and response.

**Does it hold up faster tools?** Suppose Claude calls a build and a quick lookup at the same time. With ordinary results, Claude receives nothing until the build returns, and that includes the lookup's output.

**Who should run the tool loop?** On the Messages API, your application runs it. If you want Anthropic to run the loop for you, use async tools in Claude Managed Agents instead.

**What can the tool do or return?** Plan for safe handling of async output before building. It matters most when the tool takes a risky step, such as a deploy or a payment, or returns text from outside your control.

**Where do you call Claude?** The feature is stable on these platforms:

- Claude API
- Amazon Bedrock
- Claude Platform on AWS
- Claude Models on Google Cloud, both Anthropic managed and Google managed
- Microsoft Foundry

Amazon Bedrock (bedrock-runtime) has two limits: async tools work through InvokeModel only, not Converse, and they aren't available in AWS GovCloud.